**`configRecheckIntervalMinutes`**

`configRecheckIntervalMinutes` holds the configuration re-check interval for Claude Desktop. It is an integer key in managed configuration and first shipped in v1.46388.1, released on 2026-09-04. The flat name is what goes into a plist or the registry for MDM deployment. In JSON, used for a local file or for bootstrap remote configuration, it belongs in the `lifecycle` object:

```json
{
  "lifecycle": {
    "configRecheckIntervalMinutes": "<integer>"
  }
}
```